**I'm writing my first MCP client and it has secure token storage. How do I tell the Authorization Server that I can handle refresh tokens?**

List `refresh_token` in your `grant_types` client metadata, the field where a client declares the grant types it supports. Model Context Protocol proposal SEP-2207, created on 2026-02-04, says clients SHOULD do this to advertise refresh token support. The recommendation is conditional: it applies to clients that intend to use refresh tokens and are able to store them securely, which matches your case. Advertising support is no guarantee, since the Authorization Server can still decline to issue a token under its policies. SEP-2207 is a record of the accepted design, so check the current MCP specification for authoritative wording.